*Tired of remembering `.validate()` after each call. Global switch in the Anthropic Java SDK?*

There is one, on the client builder. Set `responseValidation(true)` when you create the client, and upfront checking that responses are well-typed becomes the default for all method calls made through it:

```java
import com.anthropic.client.AnthropicClient;
import com.anthropic.client.okhttp.AnthropicOkHttpClient;

AnthropicClient client = AnthropicOkHttpClient.builder()
    .fromEnv()
    .responseValidation(true)
    .build();
```

You have to opt in like this. Out of the box, the SDK doesn't throw when a Claude API response fails to match the expected type; it raises `AnthropicInvalidDataException` only once your code directly accesses the property in question.